Combining prompt text kept in a file with prompt text passed directly became allowed in Claude Code 2.1.283. The order is fixed: the contents of the file are placed ahead of the directly passed text. Two flags were changed to take their text form and their `-file` form at the same time, namely `--system-prompt` and `--append-system-prompt`.